Helping people do their jobs better and finish work faster is the direction in which Otter is evolving, according to the company's Director of Product Management, Richard Tasker. In his account, quoted in Anthropic's Claude Platform case study, keeping a system of record for conversations remains worthwhile, but the product is becoming an assistant beyond that. He summed up the shift by calling Otter "no longer just a transcriber."